Getting local work counted toward a Claude Enterprise project depends on versions and setup. Claude Code in the terminal or on desktop must first have a project set, and it needs version 2.1.305 or later (2.1.318 for the new version of projects) or Claude Desktop 3.6556.1 or later. A Cowork task on the user's computer needs that same Claude Desktop version and one chosen project. Chat in a project and the unified chat and Cowork experience in a project are also reported, and the beta new version of projects is reported with limits. Spend reported by project falls under that project's tags.